Overnight, a data team leaves Claude Code running a migration job with nobody watching. One morning Lena, who owns the job, finds that a subagent (a helper agent given part of the work) hit a usage limit early on and slept until the limit reset. She would rather that wait had been cut off.

The control she needs arrived in Claude Code 2.1.336 on December 3, 2026: the variable `CLAUDE_CODE_RETRY_WATCHDOG_MAX_SUBAGENT_MODEL_LIMIT_WAIT_MS`. It lets unattended retry mode end a subagent's wait at some usage limits instead of sleeping until those limits reset.

Two conditions matter for Lena's job. The variable works with unattended retry mode, so the job must be running in that mode. It also covers some usage limits rather than all of them, so she should not assume that setting it ends every wait.